Six inches is the width for most company background charts in a report built by Anthropic's initiating-coverage skill. It applies to `chart_05_company_overview.png`, `chart_06_company_timeline.png`, `chart_08_product_portfolio.png`, `chart_09_customer_segments.png`, `chart_10_market_size_evolution.png`, `chart_11_industry_trends.png`, `chart_15_TAM_sizing.png` and `chart_16_competitive_positioning.png`. Two images go in at 5 inches: `chart_07_org_structure.png` and `chart_17_market_share.png`. All ten belong to the Company 101 pages and are read from the `task4_charts/` folder.